Roofing crews can't work in the rain, so a contractor's dispatch tool gives Claude a weather lookup. The Rust developer's first plan is to walk the reply's content by hand, dig the city out of raw JSON, and assemble each answer manually.

Three helpers in the Anthropic Rust SDK (beta) cover those steps. `reply.tool_uses()` iterates over the tool calls in a reply. `parse_input()` returns a call's input as the tool's Rust type. `call.result()` builds the result for that call.

```rust
#[derive(serde::Deserialize, schemars::JsonSchema)]
struct GetWeather {
    /// The city to look up
    city: String,
}

let results = reply
    .tool_uses()
    .map(|call| {
        let GetWeather { city } = call.parse_input()?;
        Ok(call.result(format!("It's sunny in {city}")))
    })
    .collect::<anthropic::Result<Vec<_>>>()?;
```

Because `parse_input()` can fail, the closure returns a result, and the `collect` gathers everything into one `Vec` or yields an error.